Most platforms already hand a running workload a signed token. Kubernetes offers a projected service-account token, Google Cloud has its metadata server, Azure runs the Instance Metadata Service (IMDS), and GitHub Actions exposes an OIDC endpoint. The token from any of these is a JWT issued by your identity provider, whose `iss` claim identifies that provider and whose `sub` and other claims identify the particular workload. Receiving it is step one of Workload Identity Federation, the Claude API feature that authenticates workloads with short-lived tokens.